**Which memory tools can change a memory store (Managed Agents on Amazon Bedrock)**

Changing the contents of a memory store takes one of four writing tools in Claude Managed Agents on Amazon Bedrock (beta): `memory_write`, `memory_str_replace`, `memory_append` or `memory_delete`. Looking at a store without altering it is the job of three reading tools, named `memory_list`, `memory_read` and `memory_search`. Without a `memory_store` resource on the session, or without the tool enabled for the thread's own agent, the tool is not offered, and a writing tool also requires a `read_write` store. All seven belong to the toolset whose `type` is `memory_toolset_20261030`.